`subject_prefix`, `claims` and `condition` are the three matchers that can make a `match` block valid in Claude Platform's Workload Identity Federation. The `match` block is the part of a federation rule that decides which incoming JWTs are accepted, and at least one of those three must be set in it. The fourth matcher, `audience`, does not count toward this minimum. Anthropic refuses a block with no matchers, and also a block holding `audience` alone, as a guard against rules that would accept every token from an issuer.